**Porting notes: moving an HTTP request from an API key to an `ant auth login` credential**

Suppose that you have a working request to the Claude Messages API in `curl` or another HTTP client, and it authenticates with an API key. You have since signed in to the `ant` CLI, the command-line tool for the Claude API, with `ant auth login`. Those login credentials can authenticate the same request, so the port is mostly a matter of headers.

**Remove `x-api-key`.** That header accepts one kind of credential, an API key. Pasting the CLI's access token into it is the wrong move, even though it looks like the smallest edit.

**Add `Authorization`.** The header follows from the credential. An API key travels in `x-api-key`, and an access token from your login travels in `Authorization` with the `Bearer` prefix:

```bash
-H "Authorization: Bearer $(ant auth print-credentials --access-token)"
```

**Test with a small body.** Before restoring your real prompt, try the ported request with a minimal payload passed through `-d`:

```bash
-d '{"model": "claude-opus-5-6", "max_tokens": 256, "messages": [{"role": "user", "content": "hi"}]}'
```

It names the model `claude-opus-5-6`, sets `max_tokens` to 256, and contains one user message.

**Stop before CI.** This port covers requests made with your `ant auth login` credentials. If the request is also going to run in a continuous integration (CI) pipeline, authenticate it there with Workload Identity Federation instead of carrying the login over.